**`fallbacks`: explicit list versus `"default"`**

`fallbacks` controls server-side fallback on the Claude Messages API. For a request with the wait tool, a running result or a late result (the elements of async tools), its two forms differ:

| Form | A model without async tool support |
| --- | --- |
| Explicit list | The request returns a 400 error |
| `fallbacks: "default"` | The API skips the model; if none is left for the refusal's category, the refusal stands |

A model that your application falls back to on the client side must support async tools as well.